**"I pinned it, and it still closes"**

An investment banking associate in new Outlook on Windows right-clicked Claude under More apps and chose Pin. He expected the assistant to stay open all day, yet it still closes when he selects a different deal email.

Claude for Outlook, the add-in that puts Claude in Outlook, involves two separate pins. The Pin command under More apps only keeps the Claude button on the ribbon and the action bar. It is a shortcut to the button and does nothing to hold the pane open.

What he needs is the pin icon at the top of the Claude pane itself. Selecting that icon before sending a request keeps the pane open as he moves between emails. He can use both: Pin under More apps for a visible button, and the pane's pin icon for a pane that stays open.